**My MCP server has to take a payment in one tool and run a login in another. How do I do that without the details flowing through the client?**

Use URL mode elicitation. In the Model Context Protocol (MCP), specification version 2026-07-28, this mode lets a server direct the user to an external URL, so the interaction happens out of band, meaning outside the MCP client. It is essential for auth flows, payment processing, and other sensitive or secure operations. Apart from the URL itself, the data is not exposed to the client.

Form mode, the other elicitation mode, exposes submitted data to the client, and servers must not use it for passwords, API keys, access tokens or payment credentials. URL mode was introduced in the `2025-11-25` specification version and may change in future revisions.